If a Zoom Video SDK iOS app behaves inconsistently after an update, the suspect is a version mismatch between the wrapper and the native SDK. When media state gets stuck, the causes to examine are listener binding or order, or a permission or device problem. An immediate join failure suggests mismatched session fields or a token that is invalid or expired. These symptom-to-cause pairs form the fast decision tree of the Video SDK iOS 5-Minute Preflight Runbook, included in the partner-built Zoom plugin in Anthropic's knowledge-work-plugins GitHub repository.